**Where does the Activity Feed say which plugins were added to a Claude Tag Bundle, and is there a cap?**

Read `plugin_ids_added` and `plugin_ids_removed` on the `ccr_agent_proxy_profile_updated` event, which the feed records when a Bundle's instructions, repositories, or plugins change. Each of the two fields lists at most 100 plugins.

Before using them, check whether the event has a `plugin_ids_incomplete` value at all. An event without one doesn't name the plugins that changed, so a parser shouldn't treat a missing value as proof of a complete list. When the value is `true`, the lists might be leaving plugins out. The Claude Tag API is in beta, and only Claude Enterprise organizations have access to it.